**`thread_continue_in_flight` in Message Threads (beta)**

`thread_continue_in_flight` is a 400 `error_code` returned by message threads, the Claude Messages API feature that holds a conversation on the server for a short time (beta header `message-threads-2026-08-12`). It points to another continue request that is still in flight. Handle it in one of two ways. Wait for the other request and continue from its response `id`, or replay, which means sending the full conversation from your own copy in a new request with `"thread": {"type": "create"}`.